At two in the afternoon, a freelance developer's server starts rejecting every event notification that Claude Platform sends to her client's system. The signature check fails each time, and she has deployed nothing today.

A rotated secret is the first thing to check in the Claude Compliance API's activity feed. The activity type `platform_webhook_endpoint_secret_updated` records that a webhook endpoint's signing secret was rotated. The previous secret was invalidated immediately, so a server that still holds the old value is holding an invalid secret. The other webhook endpoint events are `platform_webhook_endpoint_created`, `platform_webhook_endpoint_updated` for a configuration change, and `platform_webhook_endpoint_deleted`.

```http
GET /v1/compliance/activities?activity_types[]=platform_webhook_endpoint_secret_updated&activity_types[]=platform_webhook_endpoint_updated
```

If the rotation appears in the results of this `activity_types[]` filter, she gets the current secret from her client and updates the server.